**Typing the message list for the beta tool runner**

When a Python developer wants a type annotation on the conversation passed to `client.beta.messages.tool_runner`, the Anthropic Python SDK's beta loop for tool use, the entries are still written as dictionaries with `role` and `content` keys. The element type to name in the annotation is `BetaMessageParam`, found in the `anthropic.types.beta` module. That is how the ticket-processing agent in the Claude Cookbook's November 24, 2025 compaction tutorial declares its input.

```python
from anthropic.types.beta import BetaMessageParam

messages: list[BetaMessageParam] = [
    {"role": "user", "content": "Begin by fetching the first ticket."}
]

runner = client.beta.messages.tool_runner(
    model="claude-sonnet-4-6", max_tokens=4096, tools=tools, messages=messages
)
```